# Case study: messages between sessions in the Claude Agent SDK for TypeScript

Maya maintains a tool in which several Claude Code sessions send messages to one another, and two front ends attach to the same worker session. After upgrading from 0.3.346 to 0.3.349 she investigated two differences and adopted one new field.

The first difference was that her worker stopped accepting messages from a coordinator. The worker had `CLAUDE_CONFIG_DIR` set, its `settingSources` did not include `'user'`, and the coordinator used another config directory. Version 0.3.349 made sessions in that configuration refuse such messages. She wanted them delivered, so she added the exception to the worker's `settings`:

```ts
const settings = { crossSessionInbound: 'accept' };
```

The second difference was ordering. Her workers come from `prewarm()`, and a test expected a coordinator's message to arrive before the worker's prompt. Version 0.3.347 had changed a claimed `prewarm()` session to deliver messages from other sessions only after its first turn begins. She moved the information that the first turn needed into the prompt itself.

The new field solved an older annoyance. Her two front ends both asked for task output and could not tell whose reply was whose. The `get_task_output` control response has included `task_id` since 0.3.347, added for clients that share a session, and each front end now uses it to place a reply under the right task.